**Incident review: a C# job broke after moving from Claude Opus 5 to Claude Opus 5.5**

**Background.** A nightly job written with the Anthropic C# SDK labelled support tickets using Claude Opus 5. Its requests set `Thinking`, the property that configures the model's reasoning, to `ThinkingConfigDisabled` and left effort unset. That combination was valid: Opus 5 defaults `OutputConfig.Effort` to `high`, and it accepts disabled thinking at `high` or lower, rejecting it only alongside `xhigh` or `max`.

**What happened.** After the model was changed to Claude Opus 5.5, every call returned a 400.

**First attempted fix.** An engineer lowered the effort level, recalling the Opus 5 rule. The errors continued, because Opus 5.5 refuses `ThinkingConfigDisabled` at any effort. Claude Opus 5.6 and Claude Sonnet 5.6 refuse it too.

**Second attempted fix.** The engineer tried to cap reasoning with `new ThinkingConfigEnabled { BudgetTokens = 1024 }`. This produced another 400. Token budgets belong to older Claude models, where the number must be 1024 or more and smaller than `MaxTokens`. They are deprecated on Opus 4.6 and Sonnet 4.6 and have been removed from Opus 4.7+, Sonnet 5+ and Fable / Mythos 5/5.1/5.2.

**Resolution.** The team deleted the `Thinking` assignment and used `OutputConfig.Effort` to set reasoning depth, which is the control that Opus 5.5, Opus 5.6 and Sonnet 5.6 provide.

**Follow-up.** The review found a second, silent difference. With effort unset, the job had run at `high` on Opus 5, but Opus 5.5 defaults to `medium`, as do Opus 5.6 and Sonnet 5.6. The job now states its effort level explicitly.